**I've spent an hour hunting for the Amazon Bedrock setup steps for Claude's persistent agent memory. Am I searching in the wrong place, or is my model unsupported?**

Possibly the wrong place. For Managed Agents memory stores on Amazon Bedrock, the setup instructions to follow are in AWS's documentation. As for the model, Amazon Bedrock lists the feature as beta for all models, through the Managed Agents API.

Two Bedrock-specific details will help you recognize the right material. Memory store requests there use the `managed-agents-2026-04-01` beta header instead of `agent-memory-2026-07-22`, and the agent works with a store through service-run memory tools rather than a directory mounted in the sandbox. Steps that involve the other header or a mounted directory don't describe how Amazon Bedrock handles memory stores.